**Authorization server routes in a Claude Enterprise MCP tunnel**

An authorization server route is a tunnel route that points to the OAuth authorization server of an MCP server, so that OAuth sign-in works through the tunnel. It is needed in two cases: the authorization server is inside your network, or its source-IP allowlist blocks Anthropic. Either condition is enough. On Docker Compose, it is declared like any other route, under `routes` in `config/mcp-proxy.yaml` and by name under `servers` in `config/tunnel-client.yaml`.